**Design note: showing advisor activity in a Claude Managed Agents client**

*Goal.* A session viewer for Claude Managed Agents (beta) should indicate when the agent is consulting its advisor, the model that the primary thread turns to mid-turn, and when the advice has landed.

*Identifying consultations.* Every consultation gets its own platform-spawned thread, which ends itself afterward. That thread is always named `anthropic.advisor`. Lifecycle events carry the name in `agent_name`, while the delivery event carries it in `from_agent_name`, so the viewer matches on both fields.

*Signals that are unavailable.* The viewer cannot detect the start of a consultation from a tool call or an outgoing message, because neither `agent.tool_use` nor `agent.thread_message_sent` is emitted. It uses the lifecycle events. The usual sequence opens with `session.thread_created`, continues with `session.thread_status_running`, delivers the advice in `agent.thread_message_received`, reports `session.thread_status_idle` with `stop_reason: end_turn`, and closes with `session.thread_status_terminated`.

*State model.* Thread status and advice delivery are tracked as two separate flags. The platform does not guarantee that the advice comes before the idle or terminated event, so neither one may set the delivery flag.

```python
ADVISOR = "anthropic.advisor"

def classify(event: dict):
    kind = event["type"]
    if kind == "agent.thread_message_received":
        if event.get("from_agent_name") == ADVISOR:
            return "advice_delivered"
    elif event.get("agent_name") == ADVISOR:
        if kind == "session.thread_created":
            return "consultation_started"
        if kind == "session.thread_status_terminated":
            return "thread_ended"  # says nothing about delivery
    return None
```

The viewer keeps reading the primary stream after `thread_ended` and marks the advice as received only on `advice_delivered`.